# Zero servers after a rollback on an autoscaled, earlier-named cluster

**Symptom.** Self-hosted Claude Managed Agents servers on Kubernetes were stopped for a rollback. The server's normal `helm upgrade` command has been run, yet no servers are up.

**Cause.** For autoscaled servers that were stopped, the usual command leaves the replica count at zero. An upgrade or a restore leads to the same state.

**Fix.** Two runs in a row are needed.

```bash
# Run 1; keep both options if you have to retry
<usual helm upgrade command> --set server.autoscaling.enabled=false --set server.replicas=2

# Run 2, after the servers are ready
<usual helm upgrade command>
```

The second run switches autoscaling on again. Seeing a single server for a brief period afterward is normal. A conflict reported by Helm has its own remedy, the fix for `.spec.replicas` conflicts.

**Finding the objects to inspect.** If the deployment was first installed at 0.15.0 or earlier and its server values file sets `earlierNames: true`, its objects still carry their earlier names. Look for the Deployment and Service as `cma-onprem` instead of `cma-server`. Related objects mostly follow the same pattern:

| Object | Standard name | Name with `earlierNames: true` |
| --- | --- | --- |
| Migration Job | `cma-server-migrate` | `cma-onprem-migrate` |
| An environment's Job | `cma-server-environment-<name>` | `cma-onprem-environment-<name>` |
| Database password Secret | `cma-server-db` | `cma-onprem-db` |
| Inference provider credential Secret | `cma-server-upstream` | `cma-onprem-upstream` |

The Secret for the server API key and encryption key breaks the pattern: `cma-server-keys` is `cma-onprem-server`.